If an agent's persistent notes in Claude Managed Agents contain something you want to adjust, you can open the document by its path in the Claude Console or through the API and edit it yourself. The same direct access serves for importing and exporting. These documents are memories in a memory store, a beta feature. Changing one leaves an unalterable record that supports auditing and recovery to an earlier point in time, and that record is called a memory version.